**In Claude Code's OpenTelemetry data, how do I tell whether the auto mode classifier or a permission rule decided on a tool call?**

Look at the `tool_decision` events. Claude Code 2.1.301 added two fields to them, `classifier_verdict` and `permission_mode`, so that decisions by the auto mode classifier, which checks tool calls in auto mode, can be told apart from permission rules.

A third field arrived in the same release. `classifier_category` names the built-in rule that a classifier block matched, and it comes with a condition: it is added when this variable is set.

```bash
OTEL_LOG_TOOL_DETAILS=1
```

The 2.1.301 changelog attaches that condition to `classifier_category` only.